**Decision guide: retry, fix or report a Claude Managed Agents error**

Endpoints of Claude Managed Agents (beta) report failures in the standard Anthropic API error format. Each failure has an HTTP status code and a JSON body, and the nested `error.type` names the kind of problem.

```json
{
  "type": "error",
  "error": {
    "type": "invalid_request_error",
    "message": "Description of what went wrong"
  },
  "request_id": "req_011CRv1W3XQ8XpFikNYG7RnE"
}
```

*Wait and try again* for two statuses. A 429 `rate_limit_error` means too many requests were sent, and the rate limit headers indicate when to retry. A 529 `overloaded_error` means the service is overloaded for the moment, and the remedy is a retry with backoff.

*Fix the request* when the fault lies in what was sent. Status 400 with `invalid_request_error` marks a malformed request or absent required parameters. Status 404 with `not_found_error` says that the resource asked for does not exist. Status 413 with `request_too_large` says that the body is over the maximum allowed size.

*Look at the API key* in two cases that are easy to confuse. If the key is missing or invalid, the response is 401 `authentication_error`. If the key lacks permission for this particular operation, the response is 403 `permission_error`.

*Report with evidence* when something needs Anthropic's attention, for example a 500 `api_error`, which signals an internal server error. Copy the `request_id` from the body into the report, since Anthropic uses it to trace the request from end to end.